**Q: New to Claude Desktop here, my agency just set us up on Claude for Government. How can I tell which Claude model is replying to me, and am I stuck with it?**

Look at the model picker. In Claude Desktop on Claude for Government, the model picker displays the Claude model that is answering you, and it is also where you change to a different one. You aren't locked into whatever is selected: pick another entry from the list to switch.

The choices are limited, though. The picker lists the models that come with the seat tier your organization assigned to you, so you can only switch among those.